**A temporary outage during a plugin sync**

When the service fails temporarily, a client of the Plugins API for Claude Enterprise first asks whether the request can be repeated safely. If so, it retries with backoff and gives up after a number of attempts set by the developer. Changing the served version qualifies, whereas an upload needs checking before a resend. The status that usually signals this kind of failure is `503`; an internal error arrives as `500` instead.